An events company pays many freelancers nearly the same fee, so its accountant finds that a dollar figure alone can't tell her which payment settled a given bill.

When listing candidate transactions for an invoice or bill, the `tres-invoice-bill-matching` skill in the TRES Finance plugin for Claude Code tells Claude to show up to 5 in a numbered list. Each entry gives the transaction hash truncated like `0xabcd…1234`, the sender → recipient addresses in the same shortened form, the token amount and symbol, the fiat value, and the timestamp. The hash is the identifier that users recognize. The addresses and token amounts are there to disambiguate when many transactions cluster near the same fiat amount, as hers do.

If there are no good matches, the skill has Claude say so and ask for a transaction hash instead of dumping a big list of guesses.